# Design Note: Read and Edit Helpers for Claude Tag Bundle Sub-Resources

**Context.** An internal admin tool wraps the beta Claude Tag bundle methods of the Anthropic Python SDK, found under `client.beta.organization.claude_tag.bundles`. This note covers reading and editing plugins, repositories, credentials and domains.

**Shared pattern.** For all four, `retrieve` is a GET and `update` is a POST to the same path, and the two methods return the same type. Paths below follow the prefix `/v1/organizations/claude_tag/bundles/{bundle_id}`.

| Sub-resource | Path suffix | Type from `retrieve` and `update` |
|---|---|---|
| `plugins` | `/plugins` | `BetaClaudeTagBundlePlugins` |
| `repositories` | `/repositories` | `BetaClaudeTagBundleRepositories` |
| `credentials` | `/credentials/{credential_id}` | `BetaClaudeTagBundleCredential` |
| `domains` | `/domains/{domain_id}` | `BetaClaudeTagBundleDomain` |

**Decision 1: two edit helpers.** The signatures differ too much for one function. `plugins.update(bundle_id, **params)` and `repositories.update(bundle_id, **params)` need only the bundle, and so do `plugins.retrieve(bundle_id)` and `repositories.retrieve(bundle_id)`. By contrast, `credentials.update(credential_id, *, bundle_id, **params)` and `domains.update(domain_id, *, bundle_id, **params)` also need the ID of the item.

```python
def edit_by_bundle(resource, bundle_id, **params):
    # resource: bundles.plugins or bundles.repositories
    return resource.update(bundle_id, **params)


def edit_item(resource, item_id, bundle_id, **params):
    # resource: bundles.credentials or bundles.domains
    return resource.update(item_id, bundle_id=bundle_id, **params)
```

**Decision 2: deletion results are handled separately.** `credentials.delete(credential_id, *, bundle_id)` and `domains.delete(domain_id, *, bundle_id)` send DELETE to the item paths in the table. Their results are `BetaClaudeTagDeletedBundleCredential` and `BetaClaudeTagDeletedBundleDomain`, so the tool does not pass them to code written for the types that `retrieve` returns.